# Worked Example: Reading the Behavior Ranking in the AI Fluency Index

**Task.** A reader wants to know which AI fluency behaviors were common and which were rare in Anthropic's AI Fluency Index, published in February 2026.

**Step 1: Identify what is counted.** The figures are shares of 9,830 anonymized Claude.ai conversations, each with several back-and-forths, from a 7-day window in January 2026. Anthropic's privacy-preserving analysis tool was used to study them, and each of 11 behaviors was marked present or absent. One conversation could display several behaviors, so the percentages add up to more than 100. Results held steady across weekdays and across the sample's languages.

**Step 2: Read the top six.**
- Iterates and refines: 85.7%
- Clarifies goal before asking for help: 51.1%
- Provides examples of what good looks like: 41.1%
- Specifies format and structure needed: 30%
- Sets interaction mode: 30%
- Communicates tone and style preferences: 22.7%

**Step 3: Read the bottom five.**
- Identifies when AI might be missing context: 20.3%
- Defines audience for the output: 17.6%
- Questions when AI reasoning doesn't hold up: 15.8%
- Consults AI on approach before execution: 10.1%
- Checks facts and claims that matter: 8.7%

**Step 4: Compare.** Only two behaviors, iterating and clarifying the goal, appeared in more than half of the conversations. Spotting missing context, questioning reasoning and checking facts all fell in the bottom five, with fact-checking last.

**Step 5: Add the report's overall characterization.** Anthropic found the most common expression of fluency to be augmentative, which means treating AI as a thought partner and not delegating the work entirely. Those conversations exhibited more than double the number of fluency behaviors seen in quick, back-and-forth chats.